The launch-your-agent skill, Anthropic's Claude Code guide to building on Claude Managed Agents, picks the agent's model at launch. Its choice is the newest Opus-class model. From that point on, the skill has Claude show the full model slug, meaning the model's complete identifier, when it refers to the model.